The `messages` array of later Claude API requests must hold the full record of a mixed tool turn, meaning a turn in which Claude called both a server tool (run by Anthropic) and a client tool (run by your code). Three entries go in, in order: the first response as an `assistant` message, the user message with your `tool_result` blocks, and the next response as a second `assistant` message. Any other tool-use exchange is accumulated the same way.